Survey jobs at a groundwater-mapping consultancy each trigger a string of scripts, and the lead developer wants a trace view that keeps one job's commands together. She had planned to tag every log line with a home-made job label.

OpenTelemetry tracing in Claude Managed Agents self-hosted sandboxes (beta) already has that shape. A work item is the unit that the worker claims from Anthropic's queue. Each one gets a single `anthropic.environment.work` span, and the spans for its tool calls sit underneath.

The SDK environment worker, in Python, TypeScript or Go, emits these spans in its own process, and only when two conditions hold:

1. A tracer provider is registered in the worker's process.
2. The sandbox can reach the tracing backend.

Sandbox egress in a self-hosted environment is whatever the consultancy's VPC or firewall allows, so the second condition is hers to arrange.